A staging owner worries about an agent that nags for network access overnight while nobody is watching. In openshell-policy (anthropics/claude-quickstarts), `grow`, which decides agents' access proposals, has a circuit breaker that calls the same code as `agentpolicy stop`. It stops a session in two cases: the session keeps asking for access it is refused (`max_rejections`, counted since the session was last resumed), or it asks for something the Claude reviewer calls suspicious, whether the proposal was rejected or escalated.

OpenShell's own drafts do not count toward this. A denied connection is not a request, and a page the agent fetched could cause any number of them. `grow` also checks for a stop before every decision, so a stop that lands in the middle of a pass is honoured at once.